**Q: If every model is dialed down to `low` effort, does the bigger Fable 5.1 still win at interpreting charts?**

It didn't on Chartography, the chart-reading benchmark that Anthropic ran on Claude Managed Agents. At `low` effort, Claude Opus 5.5 scored 68.7 for about $0.03 USD a chart. Claude Fable 5.1 scored 62.5 for $0.15 USD, and Claude Opus 5 scored 49 for $0.16 USD. Fable 5.1 did better at `high`, its default: three runs on October 7, 2026 scored 82, 79 and 79, a mean of 80.0. Claude Sonnet 4.6 graded these runs, so the scores don't compare to the published leaderboard, and run-to-run spreads were up to 10 points.